**Where `managed-settings.json` goes on each operating system**

`managed-settings.json`, the file that carries an organization's enforced Claude Code policy, is saved in a system directory that depends on the operating system:

- macOS: `/Library/Application Support/ClaudeCode/managed-settings.json`
- Linux and WSL: `/etc/claude-code/managed-settings.json`
- Windows: `C:\Program Files\ClaudeCode\managed-settings.json`

Any tooling that already places files on your fleet can put it there. Note the spelling difference: `ClaudeCode` on macOS and Windows, `claude-code` on Linux and WSL.